**Decision guide: which Claude Code surface should you lock?**

The managed setting `strictPluginOnlyCustomization` takes `true` for a full lock or an array drawn from `"skills"`, `"agents"`, `"hooks"`, and `"mcp"`. Choose names by what you need to stop. Below, "other plugins" means every plugin except skills-directory plugins, the plugin folders under `~/.claude/skills/` or `.claude/skills/`, which stop loading under any lock.

**You want to stop user and project skills and custom commands.** Add `"skills"`. Claude Code no longer loads skills from `~/.claude/skills/` or `.claude/skills/`, custom commands from `~/.claude/commands/` or `.claude/commands/`, or skills and commands under `--add-dir` directories. Bundled skills, skills in the managed policy directory, and skills from other plugins remain.

**You want to stop user and project agents.** Add `"agents"`. Agents in `~/.claude/agents/`, `.claude/agents/`, and `--add-dir` directories are dropped. Built-in agents, agents in the managed policy directory, and agents from other plugins remain.

**You want to stop hooks that developers define.** Add `"hooks"`. This ends hooks in user, project, and local `settings.json`. It also ends frontmatter hooks in personal and project skills, custom commands, and agents, and in those under `--add-dir` directories. Hooks in managed settings and hooks from other plugins continue to run.

**You want to stop MCP servers configured in files.** Add `"mcp"`. Servers in `~/.claude.json` and `.mcp.json` no longer load. Servers from `managedMcpServers`, claude.ai connectors, `--mcp-config` servers, and servers from other plugins still do. Where `managed-mcp.json` is also deployed, its exclusive control decides which servers load.

Names combine freely. A `managed-settings.json` containing `{"strictPluginOnlyCustomization": ["skills", "hooks"]}` applies the first and third locks, and agents and MCP servers stay unlocked.